Scouts, ticketing staff and coaches at a professional sports club all use Claude, and a developer wants a script to maintain the club's official add-ons and decide who gets each one.

The Plugins API, available to Claude Enterprise organizations only, can manage any plugin whose `owner.type` is `organization`. Such a plugin's installation settings say who can use it, and they can be set for the whole organization or for one group with `POST /v1/organizations/plugins/{plugin_id}/installation_settings/{target}`.

The Python SDK lists these plugins with an Enterprise Admin API key that has `read:plugins`:

```python
client = anthropic.Anthropic()

plugins = client.organization.plugins.list(owner_type="organization", limit=20)

for plugin in plugins:
    print(f"{plugin.id}: {plugin.name}")
```

One exception applies. A plugin in a marketplace (a container of plugins) that is synchronized from Git cannot receive uploads or be deleted through the API, so those changes are made in the repository.